The sample gateway in `anthropics/claude-tag-wif-gateway-sample` validates every incoming Claude Tag identity token with four checks: the signature, an exact match against the accepted issuers, the audience that the organization registered, and expiry. A token that fails any of them is rejected with a generic 401. The checks are implemented in `gateway/auth.py` and `gateway/jwks.py`. They cover four of the five checks that the Claude Tag documentation lists, and the fifth is the subject check.